**Q: Max size for one skill served over MCP?**

Each skill that an MCP server serves to Claude through the Skills extension can hold up to 512 files and 16 MiB. Those figures cover a single skill, meaning its folder with `SKILL.md` and any other files you list in the entry's `resources`, such as `skill://pdf/templates/form.md`.

Two neighbouring limits are separate. The server's whole skill list is capped at 100 skills and 512 KiB, and `SKILL.md` itself is capped at 1 MB with 32 KiB of frontmatter as JSON. If Anthropic scans the skill, as it does for directory connectors, extra limits on fetch time, file types, and paths also apply.